**My service reads its key from a form field and says the key is invalid**

*I added the key as an environment-variable credential through the Console form for Claude Managed Agents. It's definitely the right key.*

The service probably never saw it. Credentials created in the Console are header-only by default, which differs from the API, where omitting `injection_location` enables both header and body. Your client puts the sandbox's opaque placeholder in a form field, body substitution is off, and the placeholder passes through literally. The service then rejects it with its own authentication error. A key sent in a JSON field fails the same way.

Fix it by ticking body injection in the Console form, or `POST` the credential with:

```json
{"injection_location": {"body": true}}
```

Updates merge per field, so header substitution stays enabled.